**Q: If we set a 90-day retention period for Claude Tag, does everything older than that get wiped, including Claude's memory and the Slack history?**

No. The **Retention period for Claude Tag sessions** setting on the Enterprise plan deletes inactive sessions with their transcripts, and it leaves these in place:

- Slack messages and files
- memory, the notes Claude saves
- artifacts, the pages a session published to claude.ai
- network events
- routines, the scheduled and run-once tasks
- the ongoing session of a routine that's on

The period also measures time without activity, so a session still in use isn't deleted just for being older than 90 days. Slack messages and files follow your workspace's own retention settings, so delete those in Slack.